**Three values of `display` and what each one puts in a thinking block**

A Claude model that reasons before answering returns that reasoning in a content block of type `thinking`. The block carries a signature and, depending on the request, some readable text. How much text appears is governed by `display`, a field inside the `thinking` parameter of a Claude API request.

*`"omitted"`.* Many models use this value when the request names none. The thinking blocks come back signed but with no text, so a developer who prints the `thinking` field sees nothing.

*`"summarized"`.* This is the value to set when the field is blank and the application wants to read a summary of the reasoning. The fragment below shows only the `display` field:

```json
"thinking": { "display": "summarized" }
```

Two models qualify this. Claude Opus 5.6 and Claude Sonnet 5.6 can hand back a block with no text under `"summarized"` too, and they can do so in a response that finishes normally. When that happens, look at the stop reason, which shows whether a refusal or the output limit interrupted the reasoning.

*`"titles"`.* This value asks for thinking titles, a beta feature that indicates what Claude is working on. Titles are delivered to streaming requests only, so a non-streaming call receives none. Even in a stream, some blocks have no title.

Under all three values, then, an application can meet a thinking block with nothing to show. Such a block is not damaged. As long as it has a signature it is valid, and it belongs in the next request alongside every other block from that assistant turn.